A blocked website in Claude Tag, the Claude app in Slack, shows up as a reply that the website isn't allowed, that the request was blocked, or that Claude lacks internet access. Send the link you tried to open to your admin, meaning whoever manages your organization's Claude account at claude.ai. In the meantime, ask Claude to search for the page, since a search often returns enough content to answer. Retry once the admin has allowed the website, and start a fresh thread if it's still blocked.